Three items read side by side can expose an unfair judge or a mistaken answer key: what the model wrote, why the judge scored it as it did, and what value was expected. A few of the worst-scoring baseline cases make the sample. Skipping the exercise is costly, since a bad rubric or bad expected value turns each tuning round on a Claude-powered app into harness repairs aimed at a measurement error. `/claude-api hillclimb` requires this grading spot-check before round 1.